Two user messages in a row after a two-tool assistant turn mark a Claude Messages API history that works against parallel tool calls. With placeholder names standing in for complete blocks, the mistake looks like this:

```json
[
  {"role": "assistant", "content": [tool_use_1, tool_use_2]},
  {"role": "user", "content": [tool_result_1]},
  {"role": "user", "content": [tool_result_2]}
]
```

Each tool output has been given a message of its own. The fix merges them, so that the assistant turn is followed by one entry carrying both `tool_result` blocks: `{"role": "user", "content": [tool_result_1, tool_result_2]}`.